The Skills API (`/v1/skills`) is the route for deploying Agent Skills with workspace-wide access. Uploading a Skill through it makes that Skill available to all workspace members, although sharing works differently on Claude Models on Google Cloud (Anthropic managed). The deploy step also includes documentation: the organization should enter each deployed Skill in its own internal registry with the Skill's purpose, owner, and version.